**I copied `max_tokens=4096` from a sample into an orchestrator that runs Claude Opus 4.8 at `max` effort. Too small?**

For that setup, go much larger. When Claude Opus 4.8 or Claude Opus 5 runs at `xhigh` or `max` effort, set a large `max_tokens` so the model has room to think and act across subagents and tool calls. Effort is the `output_config.effort` setting, and higher levels spend more tokens.

A reasonable default is to start at 64k tokens and tune from there. The relevant Messages API fields look like this:

```json
{
  "model": "claude-opus-4-8",
  "max_tokens": 64000,
  "output_config": {"effort": "max"}
}
```

The same starting point applies with `claude-opus-5`.